**Decision guide: does this job suit the Message Batches API?**

The Message Batches API processes large volumes of Messages requests to Claude asynchronously and cuts costs by 50%. Asynchronous means that you submit the work first and collect the answers afterward. The questions below use details from the Claude Cookbook's batch processing tutorial (October 8, 2024), which works in the Anthropic Python SDK's beta namespace.

**Is it a bulk operation?** A long list of prompts is the kind of workload batches are meant for, and the 50% reduction is the reason to consider them.

**Can the program continue without an immediate answer?** Submitting with `client.beta.messages.batches.create(requests=batch_requests)` returns an object with the batch's `id`, `processing_status` and `created_at`. Claude's replies are read later, in a separate step.

**Can it check back periodically?** The tutorial runs a `while True` loop that calls `client.beta.messages.batches.retrieve(batch_id)`, returns the batch once `processing_status == "ended"`, and otherwise waits with `time.sleep(polling_interval)`. The interval defaults to 5 seconds.

**Can each item be labeled?** The tutorial builds its request list with a list comprehension over `enumerate(questions)`, so every request gets its own `custom_id` from `f"question-{i}"`. Each result carries that label as `result.custom_id`, which tells you the input it belongs to.

**Have you looked at the expiry time?** A batch has an `expires_at` timestamp. In the tutorial's example output, it fell exactly 24 hours after `created_at`. Read the field on your own batch when planning the job.

A yes to the first four questions points toward a batch. A no to the second means the asynchronous pattern does not match the task.